After reading that streaming makes apps faster, the owner of a pet-sitting marketplace asked for it everywhere. Her product uses the Claude API for a care-question chat that owners read live, and for a background step that tags sitter profiles and stores the result in a database.

Streaming, which delivers the response as it arrives, shortens the wait people feel more than it shortens the total time. Its value therefore depends on one question: does a person watch the response come in? Pet owners in the chat do, so if that code doesn't stream yet, streaming belongs among the proposed changes, described honestly as mainly improving the felt wait. Nobody watches the tagging step, so streaming is not worth raising for it. Even for the chat, it counts as a win only after an eval and a measurement on that workload confirm it.